Runpod is a plugin listed in the Claude marketplace, where it carries the "Anthropic verified" label. Its listing describes it as the official Runpod agent skills and MCP server. The plugin therefore has two parts: a set of agent skills for working with Runpod, and an MCP server for Runpod.